**Step 5 of the math-olympiad skill: rank and vote-verify**

"Rank and vote-verify" is step 5 of the math-olympiad skill in anthropics/claude-plugins-official. Candidate solutions are ranked by verdict and verifier confidence, and the top one is put to a vote by up to 5 fresh verifier agents. The thresholds are asymmetric: 4 HOLDS verdicts confirm the proof, while 2 HOLE FOUND verdicts refute it. The skill explains that one flaky verifier shouldn't kill a correct proof, but two independent dissents are a real signal.